While drafting a project plan for a legal department's AI pilot, a project manager wonders whether the lawyers' governance reviews should wait until the technical setup is finished. Anthropic's adoption roadmap in "Claude for the legal industry" says to run them in parallel. During the foundation phase, before the Claude pilot begins, enterprise controls need to be configured for SSO, SCIM, audit logs and custom data retention. Governance is scoped at the same time: legal hold, privilege protection and data-privacy review should run alongside access setup. Her plan therefore gets two concurrent tracks in Phase 1, one for the four enterprise controls and one for the three governance items, and neither track waits for the other to finish.